**Self-test: outcomes in Claude Managed Agents (beta)**

An outcome is a target result that the agent in a session iterates toward. Cover each answer before reading it.

**1. A C# service must create a session and start an outcome in one request. Which field carries the event?**
`InitialEvents`, the spelling that C# shares with Go. Java and PHP use `initialEvents`, and the base name is `initial_events`. The field takes a single `user.define_outcome` event.

**2. What is the two-step alternative?**
Create the session first, then send `user.define_outcome` to it. In Python, the second step is `client.beta.sessions.events.send`.

**3. May a developer skip the rubric and rely on the task description?**
No, the rubric is required. It is a markdown document that describes per-criterion scoring.

**4. How might a rubric for a discounted cash flow (DCF) model be organized?**
As bulleted criteria under five headings: Revenue Projections, Cost Structure, Discount Rate, Terminal Value and Output Quality.

**5. Which Haiku and Sonnet models are supported?**
Haiku has claude-haiku-5-5 and claude-haiku-4-5-20251001. Sonnet has claude-sonnet-5-6, claude-sonnet-5-5, claude-sonnet-5 and claude-sonnet-4-6.

**6. Which family has the most supported models?**
Opus, with claude-opus-5-6, claude-opus-5-5, claude-opus-5, claude-opus-4-8, claude-opus-4-7, claude-opus-4-6 and claude-opus-4-5-20251101.

**7. Which two families remain?**
Fable offers claude-fable-5-2, claude-fable-5-1 and claude-fable-5. Mythos offers claude-mythos-5-2, claude-mythos-5-1, claude-mythos-5 and claude-mythos-preview.